**Each turn we add a "stay on task" note to the user message and remove it before the next call. Harmless on Sonnet 5.5?**

No, that pattern breaks preserved thinking. Sonnet 5.5 ties each `thinking` block, through its `signature`, to every message before it as the Claude API received it. The reminder was part of that conversation, so once it is stripped, the replayed history differs and the reasoning after that point is lost or the request fails.

A similar indirect edit is a lossy round trip: the transcript gets converted into your app's own message types and back, and something changes on the way. Nobody set out to rewrite history in either case, but what gets resent is no longer what was first sent.